**An error that is never retried ends the run too**

Not every failed request gets another attempt: the Anthropic Python SDK doesn't retry some errors. In the sample loop for async tools on the Claude Messages API, where slow calls run in your application while Claude continues, such an error ends the loop. So does a failure of the last of the 10 retries. A test run or other job in progress doesn't carry on afterward, because the loop's `finally` block stops it.